A DevOps engineer at a video streaming company wants Claude to check three things: a metrics console served over HTTPS on port 8443, a build server over SSH, and a staging service at a private network address. The plan is to add a rule permitting each one.

In the Claude Tag API (beta, Claude Enterprise organizations only), such a rule is an allow entry, a domain entry with the action `{"type": "allow"}`. When Claude works in an environment that Anthropic hosts, an allow entry can't open any of these three. HTTPS is limited to port 443, so 8443 stays unreachable even though `ports` takes numbers from 1 to 65,535. Non-HTTP protocols such as SSH are excluded as well. A private network address is likewise something an allow entry can't grant in that environment.